**Avoiding idle timeouts while Claude Opus 5.6 thinks**

A streaming client can see no summary text for a stretch while Claude Opus 5.6 reasons. With `display: "summarized"`, this model delivers each thinking summary only once the reasoning is over, whereas Claude Opus 5.5 streams it as the reasoning happens. The remainder of the response streams as before. To cover the gap, display progress and restart any idle timer whenever an event arrives, whatever its content. The event that keeps arriving, roughly once per second and empty, is `thinking_delta`.